Many end customers can share one Google Cloud project, yet trouble with one of them can still be isolated from the rest. Enterprise Frontier Safeguards (EFS), in beta, allows this through user profiles. The platform, meaning the company that serves Claude to those customers, keeps one profile per customer in its Anthropic organization. Whenever it sends a request on a customer's behalf through its EFS-enabled project, it includes the ID of that customer's profile.